The TikTok for Business MCP Server is, in the words of its Claude marketplace listing, "a standardized bridge built on the Model Context Protocol (MCP)." The listing names two groups of users, developers and advertisers, and says the server enables them to connect Claude directly to the TikTok Ads platform. It appears in the marketplace as the TikTok for Business plugin.